**Are the Console spending reports admin-only?**

*I assumed only admins could open the usage and cost reports in the Claude Console, so I've been sending our engineers screenshots. Is that really necessary?*

Not if those engineers have the Developer role. Usage and Cost reporting in the Claude Console is visible to three user roles: Developer, Billing, and Admin. Anyone who holds one of them can open the reports directly, with usage at platform.claude.com/usage and costs at platform.claude.com/cost. An engineer with the Developer role or a finance colleague with the Billing role can look at the numbers without going through you. If a teammate can't see the reports, check whether their role is one of those three.